Every hour, a cron job at a survey-research firm trades a Google service account key for a fresh access token, then copies the token to where Claude can use it. When the job stalls, Claude's reads from Cloud Storage stop.

A `gcp_service_account_key` credential in a Claude Tag Bundle removes the need for the job. With this type, Claude Tag obtains the access token from Google and attaches it to Claude's request. The credential is added through the Claude Tag API, which is in beta and available to Claude Enterprise organizations only.

The `allowed_hosts` field, which names the hosts that get the credential, should list the Google APIs that Claude calls. For Cloud Storage that is:

```json
{"allowed_hosts": ["storage.googleapis.com"]}
```

Google's token host doesn't have to be in the list. Any other Google API that Claude calls needs its own host added.